Developers who want Claude Fable 5.1 to zoom in on parts of a chart or dense image need a tool definition that lets the model select a region and get it back enlarged. That definition does not have to be written from scratch. A working one is published in the Claude cookbook's crop tool recipe, found at https://platform.claude.com/cookbook/multimodal-crop-tool.